`analysis/$system/RULE_REVIEWS.json` is where the `modernize-review` command of Claude Code's code-modernization plugin merges a person's answers about business rules (`$system` is the system's name). The live progress pane's review deck, `/modernize-review-pane`, writes the same file. Its shape is:

```json
{ "system": "<name>", "version": 1, "reviews": {
    "RULE-004": { "verdict": "confirmed", "at": "<ISO time>", "title": "<the rule's title>", "note": "<their words, optional>" } } }
```

The `reviews` object is keyed by rule id, and `note` is optional. An earlier entry is changed only when a new answer replaces it.